**Questions and answers about Circle Skills**

*What is Circle Skills, and where is it found?*
It is a plugin for building stablecoin apps, and it appears in the Claude marketplace on claude.com. The stated aim is to ship such apps faster.

*How does the listing describe the contents?*
In the listing's own words, the plugin offers "Best-practice skills for USDC payments, cross-chain transfers, wallets, and smart contracts — plus Circle's MCP server for real-time SDK and documentation guidance."

*Which address does the plugin connect to?*
The plugin includes a connection called "Circle", whose destination is api.circle.com.

*Can it help build USDC bridging?*
Yes, through the bridge-stablecoin skill. That skill builds bridging of the stablecoin USDC for a server or for a browser, using Circle App Kit or else standalone Bridge Kit and CCTP.

*Which wallets and adapters does bridge-stablecoin support?*
Browser wallets on EVM and on Solana are supported. So are two kinds of adapter, private-key and Circle Wallets. Bridge events are also among the things the skill supports.

*Is there anything for funds left in an older deposit?*
The recover-eco-funds skill handles one specific case. It recovers USDC from a legacy Circle CLI Gateway `--method eco` deposit, where the refund recipient is fixed and is the SCA's backing EOA. Stuck intents and expired intents are among the legacy Eco intents for which it is meant.